`client.messages.count_tokens` in the Anthropic Python SDK reports the token total of a request that includes a PDF. Read the file in binary mode, base64-encode it, and place the string in a `document` content block next to a `text` block:

```python
import base64

client = anthropic.Anthropic()

with open("/path/to/document.pdf", "rb") as pdf_file:
    pdf_base64 = base64.standard_b64encode(pdf_file.read()).decode("utf-8")

response = client.messages.count_tokens(
    model="claude-opus-5-6",
    messages=[{
        "role": "user",
        "content": [
            {
                "type": "document",
                "source": {
                    "type": "base64",
                    "media_type": "application/pdf",
                    "data": pdf_base64,
                },
            },
            {"type": "text", "text": "Please summarize this document."},
        ],
    }],
)

print(response.json())
```

The total arrives in the `input_tokens` field, for example `{ "input_tokens": 2188 }`.